**Loading `CLAUDE.md` from a directory added with `--add-dir`**

A `CLAUDE.md` file that sits in an extra directory passed through `--add-dir` could be loaded by Claude Code beginning with version 2.1.20 (January 27, 2026). Passing the flag was not enough on its own in that release. Loading those files also depended on setting `CLAUDE_CODE_ADDITIONAL_DIRECTORIES_CLAUDE_MD=1`.